The Compliance API Activity Feed can supply Security posture activities to a security information and event management (SIEM) system. An integration reads the feed on a schedule and stores each activity as an event in the SIEM. The requests are authenticated with a Compliance Access Key, which must cover the organization in question and carry one of two scopes: `read:compliance_activities` or `read:org_audit`.